**Who authors a pull request requested from Slack**

A reviewer may find a draft pull request in the normal review queue that links back to a Slack thread where someone asked `@Claude` to fix a bug. That pull request came from Claude Tag, and it sits in the queue alongside the ones people opened. Claude opens it under a GitHub identity of its own. The author shown on it, and on anything else Claude Tag opens on GitHub, is the Claude GitHub App.